A mobile developer named Tomasz misspelled his request for Claude's help on a github.com pull request, edited the comment to correct it, and waited. Ten minutes later the comment has no reaction and nothing has happened.

He was calling PR Steward, the Claude Code feature that works on GitHub pull requests, with this command:

```
@claude steward
```

The first signal to look for on that comment is a 👀 reaction. When the reaction is missing, there are two things to check. The command has to be posted as a new comment, not as an edit of an existing one, and the commenter needs write access to the repository. Tomasz's edit fails the first check, so he should post the command again in a fresh comment. If the new comment also gets no 👀, he should confirm that his account has write access.